Status 405 with the error "Method not allowed" is the answer that any non-POST request gets from the Pages Router signature handler for the Zoom Video SDK in the partner-built Zoom plugin for Claude (Anthropic's knowledge-work-plugins repository). A POST is processed by taking `const { topic, role } = req.body;`, signing a session JWT, and replying with `res.status(200).json({ signature })`. The request and response types are imported with `import type { NextApiRequest, NextApiResponse } from 'next';`. In the Next.js project, this handler is the default export of `pages/api/signature.ts`.